A budget analyst at a state revenue department has a fixed sum obligated for AI tools this year. He has two worries: paying per head for employees who rarely log in, and receiving a bill larger than the money set aside.

The billing model of Claude for Government, Anthropic's platform for federal and state agencies, speaks to both. There are no seat fees. Agencies pay for usage instead, in fixed increments, with a hard not-to-exceed cap. Because of that cap, spend does not exceed what the agency has obligated. The analyst's planning therefore concerns how much usage the department pays for, since no fee is attached to each seat.